**A comparison tool that crashes on empty text**

Devon wrote a small tool that shows side-by-side differences between old and new wordings of a real-estate agent bot's notes. It crashes on certain history entries because the text is missing.

In Managed Agents memory stores on Amazon Bedrock (beta), a memory version records one change, and its `content` field holds the memory's UTF-8 text as of that version. The field is `null` in three cases: when `view=basic`, when `operation` is `deleted`, and when the version has been redacted. List Memory Versions defaults to `basic`, so Devon first requests the text, which caps each page at 20 versions:

```
GET /anthropic/v1/memory_stores/{memory_store_id}/memory_versions?view=full
```

For any remaining `null`, his tool checks whether `operation` is `deleted` or `redacted_at` has a value, and labels the entry accordingly.